**Where a computer toolset click lands**

A mouse click in the computer toolset of the Claude beta Messages API lands at the (x, y) pixel position given in `coordinate`. Leaving that field out makes the click happen at the cursor's current position. The button and the number of clicks depend on which action is called. One press of the middle button is `middle_click`, one press of the right button is `right_click`, and one press of the left button is `left_click`. Two clicks with the left button are made by `double_click`.